**Lifecycle of a turn-scoped system message**

A turn-scoped system message (a beta Claude API feature, marked `clear_at: "next_user_message"`) is read by Claude until another user message arrives. Any user message triggers the clearing, including one made up solely of `tool_result` blocks. The API performs the clearing; the application doesn't. Its job is to keep sending every reminder in `messages`, whether cleared or still active. On models with preserved thinking, removing or rewording a reminder makes the thinking after it invalid. The exception is a reminder that holds something that must be removed.